A woman who runs marketing for a small online language school has started buying ads on Quora, and she wants Claude to help with the whole job, from choosing which questions to appear beside to checking whether sign-ups are being counted. The Claude marketplace lists a plugin for this called Quora Ads Optimizer - Automations.app, made by Automations.app. According to its listing, the plugin provides Quora Ads skills for question, topic and keyword targeting, Promoted Answers, creative, bidding, conversion tracking, attribution, reporting and campaign optimization. That range covers her targeting question and her measurement question within a single plugin. To get it, she opens the plugin's page in the Claude marketplace on claude.com and selects the "Add to Claude" link, which opens in a new tab.